**Code review: is "skipped" good enough as content?**

*Reviewing a PR for our browser agent. After a failure, the leftover calls get `content: "skipped"` plus `is_error`. Approve?*

Request changes. With the browser toolset (beta, Anthropic Python and TypeScript SDKs), a call left unrun because an earlier call in the same turn failed must be answered with one exact sentence:

```
Not executed: an earlier action in this turn failed.
```

Check two more fields while you're there. `is_error` has to be true, and the result has to carry `toolset_name`, copied from the skipped call itself. Anthropic's example loop keeps the sentence in a constant named `NOT_EXECUTED`. A correct answer therefore has five keys: `type` set to `tool_result`, `tool_use_id` set to the call's `id`, `toolset_name`, `content` with that sentence, and `is_error`.